Stopping after two pages of Claude Message Batches, instead of letting a `for` loop auto-paginate through everything, calls for page-level control in the Anthropic Python SDK. The page that `list()` returns supports it. Its current items are in `data` and its cursor is in `last_id`, while the methods for handling further pages are `has_next_page()`, `get_next_page()` and `next_page_info()`.

```python
page = client.messages.batches.list(limit=20)
batches = list(page.data)

if page.has_next_page():
    page = page.get_next_page()
    batches.extend(page.data)
```